**What are my options for extra HTTP headers in the C# SDK?**

*Anthropic C# SDK. I need custom request headers on Claude API calls. List the supported ways, please.*

There are two. Set `ExtraHeaders` on a `ClientOptions` object and pass it to the constructor, and every request from that client carries the header. Or call `WithOptions` on an existing client, which gives you a copy that sends the headers you specify.

```csharp
using Anthropic.Core;

AnthropicClient client = new(new ClientOptions
{
    ExtraHeaders = new Dictionary<string, string> { ["anthropic-workspace-id"] = "wrkspc_..." },
});

var copy = client.WithOptions(options => options with
{
    ExtraHeaders = new Dictionary<string, string> { ["anthropic-workspace-id"] = "wrkspc_other" },
});
```

A third form looks plausible but fails: the object initializer `new AnthropicClient { ExtraHeaders = ... }` doesn't compile.